**Q: Checking my understanding of html-plan: a screenshot for what's already shipped, a hand-built mockup for what isn't built yet?**

That's right. The html-plan blocks reference says to use screenshots for UI that exists and mocks for UI that does not. The element for a screenshot is `doc-shot`, written as `doc-shot src="before.png"`. It works like `doc-mock`, the element that shows real HTML in a frame, except that it displays a screenshot. In a plan that adds a "Send later" button to a composer, the current composer would be a `doc-shot`, and the proposed button would be drawn in a `doc-mock`.